When a team wants an MCP tunnel on Claude Platform to stop accepting connections right away, the Claude Console action that does this is **Archive**. MCP tunnels, a research preview feature, carry traffic to MCP servers hosted in a private network. As soon as a tunnel is archived, it refuses connections. Rotating the tunnel token behaves differently: rotation invalidates the current token but leaves already established cloudflared connections in place so they can drain.